"The Site Reliability Agent" is recipe 03 in the foundations sequence of the Claude Agent SDK recipes in the anthropics/claude-cookbooks repository. Its notebook is `03_The_site_reliability_agent.ipynb`, and its companion code lives in `site_reliability_agent/`. The recipe builds an SRE (site reliability engineering) incident response agent that investigates production incidents, diagnoses root causes, applies fixes and documents the results, all autonomously. It marks the step from read-only observation to read-write remediation, and it follows an incident from detection through remediation to post-mortem documentation.